The permissions file for a sports-highlights captioning service allows actions that begin with `bedrock`, and a side script authenticates with an Amazon Bedrock API key. Both are headed to Claude Platform on AWS, the Anthropic-operated Claude API accessed through an AWS account, and the developer hopes to carry them over unchanged.

Neither carries over. On Claude Platform on AWS, `aws-external-anthropic` is both the service name for SigV4 (AWS request signing) and the IAM action namespace. Amazon Bedrock uses `bedrock-mantle` for its Messages API integration and `bedrock` for `bedrock-runtime`. The service therefore signs for `aws-external-anthropic`, and its IAM policy needs actions in that namespace plus two STS actions.

The side script needs a new Claude Platform on AWS API key in place of the Bedrock key. The key alone isn't sufficient: the IAM permissions to use it must be granted as well.